Withdrawing and resubmitting is how many earlier plugin submissions reach the developer portal of Anthropic's directory. This route applies to a submission made through the earlier Claude Console form, which has lost support, when that submission shows a **Withdraw** button under **Plugin submissions** in the Console. After selecting **Withdraw**, the developer uses a claude.ai account to submit the same plugin afresh in the portal at claude.ai/directory/manage.